**Avoiding a shared Foundry key in the Claude Office add-in**

An admin who doesn't want a Microsoft Foundry resource key embedded in the add-in's manifest can have users authenticate individually instead. Every person presents their own Microsoft Entra ID token to the Foundry resource, so no shared key is needed. For users who connect this way, nothing resembling a resource key is saved on the device either. Claude for Microsoft 365 offers this as Foundry direct without an API key, also called keyless sign-in.